**Q: A one-click action misbehaved in my Claude Agent SDK email-agent demo setup. What gets recorded that would let me trace the run?**

Look in `.logs/actions/`, under `agent/custom_scripts/`, where the demo keeps its audit trail of action executions. Each record is an `ActionLogEntry`. It has a `timestamp` and three identifiers: `instanceId` for the specific action instance, `templateId` for the template behind it, and `sessionId` for the session. It also stores the `params`, the `result` (an `ActionResult`, the type that handlers return), and `duration`, measured in milliseconds. The `error` string is the only optional field.

```typescript
export interface ActionLogEntry {
  timestamp: string;
  instanceId: string;
  templateId: string;
  sessionId: string;
  params: Record<string, any>;
  result: ActionResult;
  duration: number; // milliseconds
  error?: string;
}
```